**What actually happens when a Managed Agents session hits its spending cap? Does it get killed?**

It isn't killed. A session budget in Claude Managed Agents (beta header `managed-agents-2026-04-01`) is a maximum list cost set when the session is created. While the session runs, the platform adds up the token cost of all its threads at public list prices. Once that running total reaches the cap, the session goes idle and reports the stop reason `budget_reached`. To carry on, raise the cap with `sessions.update` to a value above what has been spent, and the agent resumes the work from the point where it stopped.